An internal-tools engineer, Kofi, has a Python expense agent with one custom tool that looks up spending limits. Now he wants it to open and search text files as well, and he has started writing his own file-reading and pattern-matching functions.

He can drop that work. The Claude Agent SDK ships built-in tools, among them `Read`, `Edit`, `Bash` and `Grep`. They go into `allowed_tools` by plain name, in the same list as custom tools, which are named `mcp__{server_name}__{tool_name}`:

```python
from claude_agent_sdk import ClaudeAgentOptions

options = ClaudeAgentOptions(
    model="claude-sonnet-5-5",
    mcp_servers={"expense": policy_server},
    allowed_tools=["Read", "Grep", "mcp__expense__check_policy"],
    setting_sources=[],
    permission_mode="default",
)
```

Here `policy_server` is the in-process MCP server he made with `create_sdk_mcp_server(name="expense", ...)`, holding his `check_policy` tool. Kofi needs only reading and searching, so he lists `Read` and `Grep` and leaves out `Edit` and `Bash`.